To justify a week of engineering, the lead on a ferry-complaints sorter must show what reusing the growing conversation would save on two candidate models. Anthropic's 20-issue triage job offers numbers for prompt caching at the 5-minute duration with no pauses. On Claude Sonnet 5.5, where each session was one 40-request conversation, the average cost was $0.51 USD against $3.70 USD uncached, a factor of 7.3 at list prices as of October 12, 2026. On Claude Opus 5.5 at its default `medium` effort it was $1.02 USD against $6.93 USD, a factor of 6.8. The uncached figures were not separate runs. Anthropic re-priced the recorded tokens, charging every input token at the input price and leaving output tokens unchanged. The lead can apply that method to the sorter's own token counts.